**I copied `aws_secret_key` from our Python service into Ruby code for Claude Platform on AWS. Is that the right name, and what do the other SDKs call the key pair?**

Ruby names the secret `aws_secret_access_key`, so change that one. The explicit AWS access key and secret key, which make the client sign with SigV4, are spelled like this:

| Language | Access key | Secret key |
| --- | --- | --- |
| Python | `aws_access_key` | `aws_secret_key` |
| Ruby | `aws_access_key` | `aws_secret_access_key` |
| TypeScript, PHP | `awsAccessKey` | `awsSecretAccessKey` |
| Go | `AWSAccessKey` | `AWSSecretAccessKey` |
| Java | `.awsAccessKey()` | `.awsSecretAccessKey()` |
| C# | `AwsClientOptions.AwsAccessKey` | `AwsClientOptions.AwsSecretAccessKey` |

Rust doesn't fit the table: it uses `Auth::provider()` with `aws_credential_types::Credentials`. An API key passed at client creation takes precedence over this pair.